Every Friday, Gustavo, an office manager, drags a file called `notes.txt` into his Cowork project, and he worried that each drop erased the previous week's notes.

Cowork copies a dragged file into the project's first folder and never replaces a file that is already there. If the name is taken, the copy is saved with a number added, so a second `notes.txt` becomes `notes (1).txt`.

The numbering has a limit. If `notes.txt` and every numbered name up to `notes (19).txt` are already taken, the file isn't copied. Gustavo can avoid that by giving each week's file its own name before dragging it in.